The value `schema_enforcement_failed` belongs to two Claude API features: structured outputs and strict tools. A response that uses either one on Claude Opus 5.6 can stop with it, which is one of that model's changes from Claude Opus 5.5. Claude Sonnet 5.6 has the same behavior. Code that relies on these features with either model must expect this stop and handle it.